**So I've nailed the output format for our onboarding assistant on Claude, and I figured that covered consistency. But what keeps the actual facts steady across conversations?**

Format and context are separate concerns, and retrieval is the technique for the second. For tasks that depend on consistent context, with chatbots and knowledge bases as typical cases, use retrieval to ground Claude's responses in a fixed information set.

Grounding here means giving Claude a defined body of reference material to answer from. For your onboarding assistant, that could be the handbook entries on equipment requests or first-week setup, placed in the prompt. Anthropic illustrates the approach with an IT support assistant whose prompt contains knowledge base entries on password resets and VPN access.